**We used the offline installer for Claude Desktop on 3P. Could the app still go to downloads.claude.ai for the pieces that came bundled with it?**

Not if two conditions hold. In Claude Desktop 19.28495.1 or later, with `disableAutoUpdates` set to `true`, the app doesn't turn to `downloads.claude.ai` for a component that the offline installer includes. The offline installer for Claude Desktop on third-party (3P) has the VM workspace bundle and the Claude CLI binary built in.

Check both the version and the setting, since that behavior is tied to the two together. The model catalog is handled separately: unless you set `modelCatalogEnabled` to `false` or point `modelCatalogUrl` at an internal mirror, the app keeps requesting the catalog from `downloads.claude.ai`.